**The OneSignal plugin for Claude Code: an overview**

The Claude plugin marketplace lists a OneSignal plugin that it describes as "OneSignal onboarding for coding agents." Onboarding here means connecting a developer's own app to the OneSignal service. Working from Claude Code, the plugin installs the OneSignal SDK (software development kit, the library the app uses to work with OneSignal), sets up the credentials needed for push notifications, and checks that a real notification reaches the developer's device.

The range of supported projects is wide. The listing names ten project types: web, iOS, Android, React Native, Expo, Flutter, Cordova, Ionic, Capacitor and Unity.

The work is divided among three skills, each covering one stage of the job, and they run in a set order:

1. **setup**
2. **credentials**
3. **verify**

Roughly, the first puts the SDK in place, the second deals with keys and sender configuration, and the third confirms that a message was delivered.

Because onboarding edits a codebase and handles keys, the listing also states two practices. Each change to a file is presented as a diff, a view of what would be added or removed, and the user approves it before anything else happens to that file. Secrets, meanwhile, are kept in environment variables. Both are the listing's own description of how the plugin works.